**The only relevant thing in Claude Desktop's Developer menu is "Configure Third-Party Inference." That can't be for Claude for Government, can it? And do I need to fill in a provider and credentials?**

Despite its name, that is the right option. Choose **Developer** > **Configure Third-Party Inference**, then click **Source** in the left sidebar. On a machine that hasn't been configured yet, **Source** sits at the bottom of the list and looks dimmed, but it responds to clicks. Type the full address into **Bootstrap config URL**:

```text
https://<claude-for-government-host>/gateway-api/user/bootstrap
```

The other fields can stay as they are. Claude for Government provides the provider, the credentials, and the model list once the user has signed in.